**I thought only the system prompt could influence parallel tool calls**

On the Claude API, I want several lookups in one response for just one request. Do I really have to edit my system prompt for that?

**Answer:** No, the wording of a specific user message can also encourage parallel tool use, meaning several tool calls in a single response. This works as targeted prompting for all Claude models. Instead of:

```text
What's the weather in Paris? Also check London.
```

write:

```text
Check the weather in Paris and London simultaneously.
```

You can also name the behavior outright:

```text
Please use parallel tool calls to get the weather for Paris, London, and Tokyo at the same time.
```

Such phrasing makes parallel calls more likely for that request.